Extra headers, query parameters and body properties attached to a Claude API request don't become invisible once `build()` has run. With the Anthropic Java SDK they are set through the builder's `putAdditional` methods (trusted input data only) and can be inspected later, for instance in a test that confirms a header was added:

```java
MessageCreateParams params = MessageCreateParams.builder()
    .maxTokens(1024L)
    .addUserMessage("Hello, Claude")
    .model(Model.CLAUDE_OPUS_5_6)
    .putAdditionalHeader("Secret-Header", "42")
    .build();

IO.println(params._additionalHeaders());
```

The matching readers on the built object are `_additionalHeaders()`, `_additionalQueryParams()` and `_additionalBodyProperties()`. On JDKs older than 25, `System.out.println(...)` replaces `IO.println(...)`.